An engineering manager has a chart titled "total sessions ever started", and it keeps falling back toward zero in the evening. She asks how a running total can shrink.

Her fleet is a one-shot Claude Code self-hosted environment, a feature in public beta on Team and Enterprise plans. One-shot means `--capacity 1` with the default `--drain-grace-sec 0`: each runner, the process executing a cloud session on the company's hosts, exits moments after its one session ends, and its series vanishes with it.

The chart plots `sessions_started_total`. The runner increments this counter when it spawns the session, and the value remains visible as long as the session lives, so Prometheus picks it up reliably. Once the runner exits, though, its contribution is gone. On such an environment the counter reads closer to "sessions currently running" than to a cumulative count, and she should retitle the chart accordingly.